**Q: NIH grantee record retention in the clinical-trial-protocol skill's template: three years counted from when the last participant finishes, correct?**

The three years is right, but the starting point is not. According to `FDA-Clinical-Protocol-Template.md`, the protocol template bundled with the clinical-trial-protocol skill in Anthropic's anthropics/healthcare repository, NIH grantees must retain records for three years from the date they submit the Federal Financial Report (FFR). The clock runs from FFR submission. The same template tells investigators to follow whichever retention rule has the longest period, so if another applicable rule requires keeping records longer than the NIH three years, that longer rule governs.